Developers who want to know how core prompting principles carry over to agentic systems, the kind that plan, act, and adapt, have a recorded talk on that topic from Anthropic's Code with Claude event. That recording is linked from a session page on claude.com, under the title "The Prompting Playbook".